**`cache_control` on a Claude system prompt**

A system prompt in a Claude request accepts a prompt caching breakpoint when it is written as a list holding a text block. The `cache_control` field goes on that block, next to `type` and `text`. In Python, with the prompt text abbreviated:

```python
system = [
  {
    "type": "text",
    "text": "You are a senior software...",
    "cache_control": {"type": "ephemeral"}
  }
]
```

Follow-up requests can read the cached work when their content up to and including this block is identical, and when the cached content meets the model's minimum length.